**`input.A`, `input.location` and `toolUse.Input["a"]`: reading tool arguments**

`input.A` reads an argument in a Go handler, where `input` is the handler's input struct. `input.location` does the same in Java, where `input` is a parsed instance of the tool's input class. `toolUse.Input["a"]` is the form in Anthropic's C# example, whose `Run` delegate finds each argument by key and converts it:

```csharp
var a = toolUse.Input["a"].GetDouble();
```

All three run inside the tool runner, the beta feature of the Claude SDKs that executes a tool whenever Claude calls it.